**Q: Blank Owner cell in my policy-diff summary. I take it that means we never set an owner for that policy in the config?**

A: That's right. When a matched policy has no owner in the config, the `policy-diff` skill of claude-for-legal's regulatory-legal plugin has Claude leave the Owner cell blank in the summary table and append a note listing the policies that lack owners. You can assign them with `/regulatory-legal:cold-start-interview --redo` or by editing the policy library in `~/.claude/plugins/config/claude-for-legal/regulatory-legal/CLAUDE.md`. The note explains that owners are needed so that `gap-surfacer`, the skill that turns Partial and Full gaps into tracked items, can route them. Once the library is populated and owners are set, `policy-diff` tells Claude to say nothing about config.